**From a saved JPEG to a Claude answer in the terminal**

A photo saved on disk can go to the Claude Messages API from a shell without a separate base64 step. These commands save a JPEG with `curl`, then ask Claude Opus 5.6 about it through the `ant` CLI:

```bash
curl -sSo vision-example.jpg \
  https://platform.claude.com/docs/images/vision-example.jpg

ant messages create <<'YAML'
model: claude-opus-5-6
max_tokens: 1024
messages:
  - role: user
    content:
      - type: image
        source:
          type: base64
          media_type: image/jpeg
          data: "@./vision-example.jpg"
      - type: text
        text: What is in the above image?
YAML
```

The `data` value is a path, and `ant` encodes that binary file as base64 because of the `@` prefix.